**How an MCP application reacts to a change immediately**

Refreshing the tool registry and updating the LLM's available capabilities are the steps an AI application takes right after a Model Context Protocol (MCP) server signals a change. The registry is the application's record of the tools it can offer the model. To hear the signal, the application holds a channel open, filtered to the kinds of change that matter to it. That channel is the MCP notification stream, which is opt-in under protocol version 2026-07-28 and does not guarantee that every message is sent or received.